A board-game publisher had Claude translate its rule cards in one bulk job, and the developer now wants the translated words as strings to print. In the Anthropic C# SDK, a Message Batches API result does not hand over text directly. He first calls `item.Result.TryPickSucceeded(out var ok)` to get the successful outcome. Its `ok.Message.Content` is a collection of content blocks, so he unwraps each with `Select(b => b.Value)`, keeps the text ones with `OfType<TextBlock>()`, and reads `Text` from each. The filtering uses `System.Linq`.

```csharp
using System.Linq;

// client is an AnthropicClient; batch has ended
await foreach (var item in client.Messages.Batches.ResultsStreaming(batch.ID))
{
    if (item.Result.TryPickSucceeded(out var ok))
    {
        foreach (var text in ok.Message.Content.Select(b => b.Value).OfType<TextBlock>())
        {
            Console.WriteLine($"{item.CustomID}: {text.Text}");
        }
    }
}
```